**One setup step for dependencies, both Claude Code and the API?**

*I'd like my Skill's instructions to begin with "install these packages" and be done with it.*

A single install step won't fit both, because Agent Skills follow different package rules on each surface. On the Claude API, nothing can be installed during execution: only pre-installed packages are available, so the step can't run and the Skill has to make do with what is already there. In Claude Code, a Skill may install packages, but global installation is discouraged. Install them locally only, so the Skill doesn't interfere with the user's computer. If you want one Skill for both, choose dependencies that the Claude API already provides, and keep any Claude Code installation local.